**Briefing: the Zapier plugin in the Claude marketplace**

Zapier is one of the plugins listed in the Claude marketplace, at claude.com/marketplace/plugins/zapier. The listing describes three things a user can do with Zapier actions: discover them, enable them, and execute them. All three happen directly from the user's client, meaning the application in which the user is working.

*Two modes of use.* According to the listing, the plugin serves two kinds of work. The first is the one-off action, a single operation run once. The second is the automation, which is built from triggers and actions. A trigger is the event that starts an automation, and an action is an operation that gets carried out. The headline puts both modes in one sentence: "Run one-off actions or build automations with triggers and actions".

*How many apps.* The listing gives two different counts for the plugin's reach. Its headline description opens with "Automate workflows across 10,000+ apps." The body text further down reads "Connect 8,000+ apps to your AI workflow." The page does not explain the gap between 10,000+ and 8,000+. Anyone repeating a figure should say which line it comes from: the larger number belongs to the headline, and the smaller number belongs to the body text.